Recruiters at a staffing agency paste outside text into Claude Enterprise chats all day. The agency's security lead worries that some of it hides instructions meant to steer Claude, an attack called prompt injection, and occasional spot checks are all she has.

TrendAI's integration with the Claude Compliance API replaces the spot checks. It automatically collects and monitors Claude chat activity across the organization and scans it for prompt injection, harmful content, and sensitive-data leakage. It then correlates the findings with broader security signals through SIEM and XDR, the systems that gather and connect security events, to support investigation.

Conversation content is available through the Compliance API for Claude Enterprise but not for Claude Platform. The Primary Owner enables the API at Organization settings > API, an access key is created under Keys, and the TrendAI setup guide covers the rest.